**User-written and model-written memory in one agent**

A coding agent benefits from knowledge that its developer supplies deliberately and also from lessons it records on its own. Claude Code keeps these in two separate but complementary systems, distinguished by author: what the user writes goes in CLAUDE.md files, and what Claude writes goes in auto memory. Those two cover cross-session persistence. For long conversations within a session, Claude Code adds a third mechanism, compaction, which distills the context window into a summary.